Microsoft Entra tokens for an audience app registration with `requestedAccessTokenVersion: 2` are v2.0 tokens, and an Azure workload that exchanges them for Claude API access needs the v2.0 issuer registered with Anthropic. The Claude Console does not preselect it: the wizard starts on v1, a default meant for tenants with existing registrations that emit v1.0 tokens. After clicking **Connect workload** and opening the **Microsoft Entra** tile, choose **v2.0 (login.microsoftonline.com)** in the **Token issuer** selector.